**Which Linked billing apps have a shorter publishing path**

Publishing without a review, going live without a homepage or domain proof, and editing a live app without a domain check, confirmation, or review: these three exceptions come together in the Claude Platform OAuth beta. They apply to a Linked billing app after its testing stage, and the condition is how the developer's organization pays Anthropic. If it receives invoices for API usage and purchases no prepaid credits, it has invoiced billing and gets all three.